**I'm new to the Claude API. If a call from the Anthropic Python SDK hangs, will my script wait forever?**

Not with the default settings. A non-streaming request, meaning one where you wait for the complete response, has a 10-minute timeout in the Python SDK unless you configure a different one. The exception that signals a timeout is `APITimeoutError`.

Your script can still wait longer than 10 minutes overall. Timeouts are among the failures that the SDK retries, and by default a timed-out request is retried twice. The 10-minute figure comes from the `timeout` option and the retry count comes from `max_retries`, so adjust those two if the defaults don't suit your application.